**Q: New to this. I haven't set up my profile for the commercial-legal plugin yet. What happens if I try a vendor review anyway?**

The vendor-agreement-review skill (anthropics/claude-for-legal) tells Claude to check the practice profile at `~/.claude/plugins/config/claude-for-legal/commercial-legal/CLAUDE.md` first. If the file is missing or still contains placeholders, Claude is to say so and offer two choices. One is to run `/commercial-legal:cold-start-interview`, which the skill describes as taking 2 minutes, to configure the profile so that the review follows your playbook. The other is to say "provisional" and get a review against generic defaults. In that case every output is tagged `[PROVISIONAL — configure your profile for tailored output]`, so you can see how the review works before committing.